Olu has just shipped a shopping assistant for a music-gear store and wants proof that later turns reuse the cached prompt. The reference agents in Anthropic's `anthropics/commerce-agents` repository report it in two places. The `turn_complete` event carries `usage`, the turn's calls summed by `usage_totals` in `commerce_common/turn.py`, along with `elapsed_ms`. Every model call also logs one line with the same counters and its own time through `log_model_call`, on `shopping_agent_runtime.orchestrator` and `merchant_agent_runtime.orchestrator`. The commerce-prompt-caching skill gives the reading rule: zero cache reads on the second turn of a conversation means the prefix changed. Olu sends two messages in one conversation and checks the second turn's `usage`; if reads are zero, he looks for what altered the tools, system text or earlier messages.